An internal code-review bot makes two requests for every job: one to open a conversation with its agent, and a second to deliver the instructions. The developer would like to cut this to one.

Claude Managed Agents lets session creation carry the first message. A session is a stateful interaction that references a pre-created agent and an environment, the template for the container where tools run. Its optional `initial_events` parameter takes events that are processed in order at creation. With the Python SDK:

```python
session = client.beta.sessions.create(
    agent=AGENT_ID,
    environment_id=ENVIRONMENT_ID,
    initial_events=[
        {"type": "user.message", "content": [{"type": "text", "text": "Review the auth module."}]},
    ],
)
```

The `user.message` event holds a `content` list with a text block. Because the array is non-empty, the agent loop starts within this call and the session comes back already in `running` status.